An observing-night planner for amateur astronomers produces a short list of targets, so its developer sized the agent's token allowance by the length of that list. He left out the weather lookups, the star catalog results, and the reasoning in between.

On the Claude API, task budgets (beta) count all of that. The `total` field of `task_budget` is the number of tokens `claude-opus-5-6` can spend across the agentic loop, with thinking, tool calls, tool results, and output drawing on one figure. A short final answer backed by bulky catalog results therefore needs a `total` that covers those results too. The neighboring `type` field is always `"tokens"`.

With the Python SDK, both arguments go on a `client.beta.messages` call:

```python
output_config={"task_budget": {"type": "tokens", "total": 100000}},
betas=["task-budgets-2026-03-13"],
```